`history.md` is the per-matter event log used by the `matter-workspace` skill in the litigation-legal plugin of Anthropic's claude-for-legal repository. It is append-only, with the most recent entry at the top. The skill seeds it with a dated "Matter opened" entry:

```markdown
## [YYYY-MM-DD] — Matter opened

Intake completed. Slug: `[slug]`. Status: active.
```

The entry also has room for any initial context worth preserving beyond what `matter.md` holds.